**Q: What is Anthropic's Enterprise Frontier Safeguards, and does using it mean giving up zero data retention?**

No, the two are designed to work together. Enterprise Frontier Safeguards (EFS) is an offering that Anthropic developed for its business customers. According to Anthropic, it provides state-of-the-art detection of sophisticated misuse while remaining compatible with zero data retention, usually shortened to ZDR. In this context, ZDR means that neither Anthropic nor any cloud provider retains the enterprise's data. A business that adopts EFS therefore gets Anthropic's misuse detection without its data being kept by Anthropic or by the cloud provider through which it uses Claude.